**Q: Tax lots in Public Holdings: supported? Tool names?**

Supported, with three tools: `get_tax_lots`, `get_tax_lots_csv` and `get_tax_lots_for_symbol`. All three begin with the same stem, `get_tax_lots`; one is the bare stem, one adds the suffix `_csv`, and one adds `_for_symbol`. They are the last three entries in the alphabetical list of 24 tools shown for Public Holdings, the connector in the Claude marketplace that brings a Public investment portfolio directly into Claude. No other tool in that list has `tax` in its name.